**Code Mode, auto mode, Claude Code v2.1.325. The classifier allowed the new code, yet I get prompts about older code that's still running. Fix?**

Update Claude Code to v2.1.327 or later. In versions before v2.1.327, Code Mode (the experimental feature where Claude writes JavaScript that makes tool calls) could ask you about the remaining calls in running code once Claude started new code, even when auto mode's classifier had allowed that new code. Updating gives you fewer of these permission prompts, not zero. In auto mode you can still be asked about calls in code you approved yourself, and in earlier code still running, after repeated classifier blocks or because of an `ask` rule or a `PreToolUse` hook on `REPL`.